`ant beta:sessions connect --web` serves a browser page, the Console's session viewer, for a Claude Managed Agents session. That page talks only to the local `ant` process. The process, part of Anthropic's `ant` CLI for the Claude API, is what makes the API calls. As a result, credentials never leave the CLI.